A database admin tool sends slow SQL queries to Claude Sonnet 5 at `medium` effort. Simple rewrites come back fast and contain exactly what was requested. For tangled queries with many joins, the analysis is shallow, and the developer has started stacking "dig deeper" phrases into the prompt.

Claude Sonnet 5 respects the effort parameter strictly, especially at the low end. At `low` and `medium`, it scopes its work to what was asked and does not go beyond the request. That behavior is good for latency and cost, which explains why the simple rewrites work well.

For shallow reasoning on complex problems, raising effort to `high` or `xhigh` is better than prompting around it. The developer can send the tangled queries at one of those levels, leaving headroom in `max_tokens` for thinking and tool calls.